Single sign-on for an LLM gateway is a Claude Desktop setup in which every user signs in with their own work account. The accounts come from Microsoft Entra ID, Okta, or another OpenID Connect (OIDC) provider, and the administrator hands out no shared API key for the gateway. Sign-in happens in the user's browser. From then on, Claude Desktop attaches a per-user token to every request it sends to the gateway, and the gateway checks that token to confirm who the user is.